Shared responsibility is the security arrangement behind self-hosted sandboxes in Claude Managed Agents, which is in beta. Anthropic's side covers what Anthropic runs in every environment: the integrity of sessions and the work queue, isolation between tenants, and agent-context minimization. The developer who hosts the sandbox takes the rest. That list includes hardening the sandbox image, controlling outbound network traffic, storing and rotating credentials, separating untrusted workloads, limiting what tools are permitted to do, deciding how long logs and session content are kept, and managing the local copies of memory stores.